Chloe just configured a Cloud Storage bucket for Claude on Google Cloud's Agent Platform, and her report prints blanks for the bucket's location and project ID. She suspects a parsing bug.

Blanks are expected at this stage. In the Claude API's beta Google-managed project data controls (`GET /v1/organizations/providers/google/projects/{project_number}/data_controls`, header `anthropic-beta: google-managed-data-controls-2026-09-01`), an `enabled` `storage` control has a `buckets` map keyed by region code, which leaves out regions with no bucket. Each entry has:

- `bucket_name` and `project_number`
- `kms_key_name`: the resource name of the Cloud KMS key the bucket encrypts objects under by default
- `location`: as Cloud Storage reports it
- `project_id`: the ID of the project holding the bucket

The last three are `null` until the region has confirmed the bucket. `kms_key_name` is also `null` when the bucket has no default key, so her report keeps that field nullable.